The message body of a hookify rule is the markdown content that follows the YAML frontmatter, and Anthropic's hookify plugin shows it to Claude when the rule triggers. The writing-hookify-rules skill lists four qualities of a good message: it explains what was detected, explains why that is problematic, suggests alternatives or best practices, and uses formatting such as bold and lists for clarity. The skill's example message includes this part:

```markdown
**Alternatives:**
- Use a proper logging library
- Remove before committing
- Use conditional debug builds
```